A platform engineer moved his team's Claude Code work into cloud sessions on an environment the company hosts itself. He reasons that since the infrastructure is theirs, he should be able to skip nearly all approval prompts, yet that option isn't offered.

This is expected. Claude Code cloud sessions support three permission modes, the settings that govern whether Claude asks before editing files or running commands: Accept edits, Plan, and Auto. Bypass permissions is unavailable in cloud sessions, and a self-hosted environment is no exception.

For fewer interruptions he can choose Accept edits, which in most cloud sessions lets Claude run most shell commands and make most file edits without asking. Auto, where available, drops routine prompts and has a background classifier check actions such as most shell commands and network requests against his request.